A plant-disease advice line for farmers has an admin screen with a "how hard should the model try" dropdown. The developer wants to prefill it with each model's normal setting and cannot find a value for Claude Haiku 4.5.

There is none, because the effort parameter, which steers adaptive thinking, is not supported on Claude Haiku 4.5. The dropdown should be hidden and the parameter left out whenever that model is selected.

For the current models, the defaults on the Claude API are:

| Model | Default effort |
| :-- | :-- |
| Claude Haiku 5.5 | `medium` |
| Claude Sonnet 5.6 | `medium` |
| Claude Opus 5.6 | `medium` |
| Claude Fable 5.2 | `high` |

To control thinking on Claude Haiku 4.5, the advice line uses manual extended thinking instead, with `thinking.type: "enabled"` and `budget_tokens`.